**Q: New here. Claude's comments on my pull request have red, yellow and purple circles. What do they mean?**

The circles are severity markers. Code Review, the managed service in which Claude reviews GitHub pull requests, gives every finding one of three levels:

- 🔴 **Important**: a bug that should be fixed before merging
- 🟡 **Nit**: a minor issue that is worth fixing
- 🟣 **Pre-existing**: a bug the codebase already had before this pull request

Red findings are the ones to deal with before you merge. Yellow ones are small but still merit a fix. A purple marker tells you the bug predates your pull request, so your change didn't introduce it.